# Worked Example: Identifying a Claude API Analytics Call in Existing Code

Suppose a developer inherits a script that talks to the Claude API and finds a request with this method and path:

```
GET /v1/organizations/analytics/usage_report
```

The developer wants to know what the call is, what it fetches and how Anthropic labels it. Three steps answer those questions.

**Step 1: Match the path to an operation.** A GET request to `/v1/organizations/analytics/usage_report` is the operation that Anthropic's API reference calls "Get Token Usage Over Time." It appears on the page headed "Usage Report," which is filed under the beta organization analytics documentation on platform.claude.com.

**Step 2: Work out what the script retrieves.** According to Anthropic's description, the operation returns token usage across a date range, tracked over time. A token is a unit of text processed by a model. The inherited script is therefore asking for token usage figures that cover a span of dates.

**Step 3: Record the label.** Anthropic's documentation places the tag [Legacy] at the front of the endpoint's description. That label belongs in the developer's notes, next to the fact that the endpoint is documented in the beta area of the reference.

The finished note could read: "This script calls Get Token Usage Over Time, the Claude API's Usage Report endpoint under beta organization analytics. It fetches token usage over a date range, and Anthropic marks it [Legacy]."